Two situations call for spelling out languages to Claude. In the first, a message has to move from one known language to another, and the prompt should name the pair, as in `Translate the user's message from German to Korean. Respond with only the translation.` In the second, users pick their own language while the application is running. Their selection shouldn't be left for Claude to guess from what they type; it gets interpolated, or inserted, into the system prompt.